The working folder in Claude Cowork is a folder on your machine that Claude reads from and writes to. For on-brand content, drag in the campaign brief, the brand guidelines and two or three best-performing past pieces, then point Claude at it. Each asset is written against those references and saved back as a separate file. An example folder, Content / Spring-Launch, holds campaign-brief.docx, brand-guidelines-2026.pdf and top-performing-examples.docx.